The chief operating officer of a mid-sized asset manager learns that a rival bought Claude access for roughly as many staff as her firm did, yet the rival's analysts seem to get far more done with it. She wants to know why.

Anthropic's guide "The AI Investment Firm" says this gap is possible: two investment firms can equip the same number of people with Claude and see different results. According to the guide, what an analyst gets from Claude depends on what the firm has built around it. It names three things to examine: which systems Claude can read and write, how much of the work Claude is trusted to finish, and whether the team's best methods are written down where everyone can run them. Her comparison should start with those three questions rather than with the seat count.